**Markdown references to non-text payloads in eval traces**

A markdown reference stands in for an image or binary payload inside an eval trace, the per-case transcript recorded while hill-climbing a Claude-powered app against a fixed eval. It is placed at the point in the turn where the payload appeared. Images use this form:

```markdown
![](<path from flow root>)
```

Any other payload type gets a link. With the reference in place, the report shows a thumbnail and the analyzer subagent that reads traces can open the real file. A bare placeholder such as `<[binary: 12kB]>` is reserved for payloads that are not worth keeping.